Research, contract summaries, issue spotting, and draft replies to internal legal questions are what in-house lawyers can get from workflows that draw on their company's own playbooks, its institutional knowledge, and a privileged setup designed for in-house teams. These are the proprietary legal workflows of GC AI, whose intelligence layer runs on Anthropic's Claude through the Claude Platform.